**The two halves of the Claude Security fix job's output**

The fix job in the Claude Security plugin for Claude Code turns selected security findings into suggested patch files, and what it writes comes in two halves. The first is `patches.json`, a working record that the Security Lead agent writes by hand. The second is the set of products, which the script `patch_artifacts.py` renders. That script has two inputs: the `patches.json` record and the raw diffs that git wrote for the fixes.